`${CLAUDE_SKILL_DIR}` is a variable for Claude Code skills that was added in version 2.1.69 (March 5, 2026). Written inside the content of a skill's SKILL.md file, it let the skill reference its own directory. The exact form includes the dollar sign and the braces:

```
${CLAUDE_SKILL_DIR}
```